The owner of a small marketing agency has two complaints. He doesn't know what to set up first to try an AI tool on his team's operations work, and the reports his team already produces get read once and lead to no action.

Both points appear among the lessons of "Claude for Marketing Ops and Analytics", an on-demand webinar from Anthropic. For the first, it teaches how to get started: setting up Claude Cowork with the connectors and skills that marketing ops workflows need. For the second, it teaches how to turn reports into shareable dashboards and into follow-up tasks that a team can act on. The presenters are Ian Chan and Annabel Custer, two members of Anthropic's marketing team who run Claude Cowork workflows every week.